Fallback credit on Claude Platform (beta) changes the bill and nothing else about caching. When a refused request is retried on a fallback model, meaning the other model chosen for the retry, the credited tokens are charged as cache reads. The fallback model's cache is nevertheless written during that retry. As a result, the next turn sent to the same model can read the cached prompt.